Anthropic Sandbox Runtime (srt) on Linux currently directs traffic through its proxies with three environment variables: `HTTP_PROXY`, `HTTPS_PROXY` and `ALL_PROXY`. This works for most applications, but programs that don't respect the variables may ignore them and are left unable to connect to the internet. Among future improvements, srt's README lists support for `proxychains` with `LD_PRELOAD` on Linux, which would intercept network calls at a lower level and make bypass more difficult.